**Q: I'm building an MCP connector for Google Search Console and keep getting tangled up in permissions. Does the Automations.app plugin have anything for that?**

Yes. The GSC (Search Console) Optimizer - Automations.app plugin in the Claude marketplace includes a skill named `gsc-api-access-and-revocation`, and its listing says to use it when designing or troubleshooting a GSC (Google Search Console) API or MCP connector. The skill reviews five things: Search Console OAuth scopes, property permissions, grant isolation, revocation, and allowlists of authorized read operations. Because both design and troubleshooting are named uses, it applies to a connector still being planned as well as to one that already exists and has an access problem.